**Q: I'm drafting a design checklist for a non-promptable offering on Claude Platform. How should I organize it?**

Use three headings, matching the three groups of guardrails. A non-promptable offering needs limits that the product enforces, and each group covers one part of that job.

1. **Guardrails that limit output.** Return your own data through structured outputs, or have Claude answer only from your content and check replies with citations.
2. **Guardrails that limit instructions.** Write every instruction yourself, and protect against instructions hidden in files, transcripts, and web pages.
3. **Guardrails that keep the limits working.** Screen requests and replies, check for workarounds, test the limit, monitor it, and fix gaps.

The third group continues after launch, since testing repeats when the model, the prompt, or a feature changes.